Capping what future sessions of a Claude Managed Agents deployment may spend depends on pricing: unless the deployment agent's model has a public list price, the Claude API rejects the update request. For a multiagent roster the check recurs, because the whole roster is validated again each time a fire of the deployment copies the cap, and it fails closed in the same manner. The ceiling is replaced in full when updated, and null removes it, leaving later sessions uncapped. All of this is controlled by `budget` on the beta Update Deployment endpoint, `POST /v1/deployments/{deployment_id}`.